**Worked Example: Reading `results_table()` in the Claude Cookbook's Cost Optimization Notebook**

The Python notebook for "Cost Optimization on the Claude API" defines a helper, `results_table(rows, *, numbered=False, ref="baseline")`, that renders an HTML table comparing agent configurations. Each row is a `(label, trials)` pair, and each trial is a dict holding `correct`, `n`, `per_task` and `turns`. The figures below are invented to show the arithmetic.

```python
rows = [
    ("baseline", [
        {"correct": 18, "n": 20, "per_task": 0.20, "turns": 100},
        {"correct": 20, "n": 20, "per_task": 0.22, "turns": 110},
    ]),
    ("variant", [
        {"correct": 17, "n": 20, "per_task": 0.10, "turns": 96},
        {"correct": 19, "n": 20, "per_task": 0.11, "turns": 104},
    ]),
]
display(results_table(rows))
```

Pass rate, cost per task and request count are each averaged over a configuration's trials. The baseline passes 38 of 40, or 95%, at a mean of $0.21. The variant passes 36 of 40, or 90%, at $0.105. Because the first row is the cost baseline, the variant's change is `cost / base - 1`, which is 0.105 / 0.21 - 1.

| config | trials (pass/n) | mean pass | requests | $ / task | $ / 10k tasks | vs baseline |
|---|---|---|---|---|---|---|
| baseline | 18/20 · 20/20 | 95% | 105 | $0.2100 | $2,100 | — |
| variant | 17/20 · 19/20 | 90% | 100 | $0.1050 | $1,050 | -50% |

Quality and cost sit side by side: the variant halves the spend and loses five points of pass rate. The table does not say which tasks failed. That detail comes from the companion helpers `trial_header()` and `trial_row(label, trial, res, note="")`, which print a line for each trial with config, trial, pass/n, requests, $ / task, $ / 10k tasks and the list of misses.